**On-call handover: a research session stopped slightly above its cap**

*System.* A nightly job uses the Python SDK to create a Claude Managed Agents session (beta, header `managed-agents-2026-04-01`) on the Claude API. A session is an instance of an agent inside an environment. The job creates it like this:

```python
session = client.beta.sessions.create(
    agent=agent.id,
    environment_id=environment.id,
    budget={
        "type": "limit",
        "max_list_cost": {"amount": "125", "currency": "USD"},
    },
)
print(session.budget.max_list_cost.amount)  # 125
```

The printed `125` is in US cents, so the cap is $1.25.

*Observed.* The session paused before finishing its task and was idle with the stop reason `budget_reached`. Its final list cost sat a little above $1.25, and a teammate asked whether the cap had failed.

*Finding.* Both observations match how budgets work. The platform keeps a running total of what the session consumes, priced at public list rates, and that total is the list cost. Once it reaches `max_list_cost`, no further model request is issued, and the session pauses and goes idle with `budget_reached`. The check happens between model requests, never in the middle of one. The request that crosses the line is allowed to complete, which is why the final figure can end a fraction past the cap.

*Options for this session.* Because the budget was attached at creation, it can be changed or removed now.

*Open item.* A second job creates its sessions with no `budget` at all. Those existing sessions can't be given one afterward, since a budget can only be attached when a session is created. The fix belongs in that job's `create` call and covers the sessions it creates from then on.

*If the job moves to Amazon Bedrock.* Most session samples need changes there, and some features don't apply.